Searching through dashboards, exporting reports and reviewing mentions manually are the tasks that one Claude marketplace app offers to replace with conversation. In their place, the user asks Claude about a brand, a competitor or a campaign, and the reply is grounded in that user's Brand24 data. This is the Brand24 app in Claude, a social listening app listed with the tagline "Analyze online discussions".